When services behind a network boundary accept any caller from that network, an attacker who reaches the boundary will pivot through it. For this reason Anthropic ranks network segmentation as a backstop for AI agent deployments, still useful for cutting blast radius and noise. The main defense sits with the receiving service, which admits only callers named in its policy, with each workload holding a cryptographic identity of its own. Anthropic's guide "Zero Trust for AI agents" calls this primary control identity-based isolation.